**Q: We run several different executor models with the advisor tool. Is there one advisor value that works for the whole fleet?**

Yes, `claude-fable-5-2`. Every executor model (the model doing the main work) accepts Claude Fable 5.2 as its advisor in the beta advisor tool, so you can set the advisor's `model` to that ID and leave each executor unchanged.

Check two things first. A Claude Fable 5.2 advisor returns its advice encrypted, which affects any code that reads the advice text, so review the advisor tool's result variants if yours does. Also, changing the advisor's `model` is an edit to `tools`, so make the change in new conversations.